The Cyber Verification Program (CVP) requires data retention for everyone enrolled, so that Anthropic can help monitor and mitigate cyber misuse. There is one exception. An organization that had a data retention exemption for Claude Fable or Claude Mythos models made available to it before December 15, 2026 can use CVP with legacy zero data retention (ZDR), for internal use. Its Anthropic account team can provide more information.